**Q: As I understand it, `/context` behind a Claude apps gateway on Bedrock counts tokens by firing off a tiny one-token model request. Still true?**

That was the old method, and Claude Code 2.1.295 replaced it. Behind a Claude apps gateway on Amazon Bedrock, the gateway now obtains token counts from AWS's CountTokens API instead of sending a one-token model request. These are the counts that `/context` and large file reads depend on. There is a permission step: to use the new route, `bedrock:CountTokens` must be granted. So if you administer such a gateway and want the improved counts, grant that permission on the AWS side.